A Claude Free or Claude Pro user trying to delete many conversations on claude.ai may find that the way to mark chats isn't where it was expected. When tabs are present but none of them is a Chats tab, marking is done in Recents by hovering over a chat and ticking its checkbox. Where a Chats tab does exist, hovering over a chat and clicking "···" leads to "Select." If "Select" is not visible, clicking the filter icon is the first step.